**Q: We're on an older release of the Claude Security plugin. Will security patches be backported to it, and can I report a bug against that version?**

There is no older branch for patches to land on. According to the security policy of the Claude Security plugin for Claude Code, security fixes land on the latest released version of the plugin, and there are no long-lived support branches. The policy asks you to update to the newest version before reporting a vulnerability. When you do report, privately through Anthropic's responsible disclosure program, include the plugin version from `.claude-plugin/plugin.json` if you can.